Activating HIPAA compliance and accepting Anthropic's Business Associate Agreement (BAA) is not enough for a Claude Enterprise organization to have its members' local Claude Code and Cowork sessions covered. Those sessions, which run on a member's own computer, are called Claude Code (local mode) and Claude Cowork (local mode), and they need one more action from the Primary Owner. To get them covered under the BAA, the Primary Owner also applies the HIPAA configuration, and applies it to both products.